Noor has a terminal open and an API key, with no SDK installed. She wants a quick look at how large a prompt is before she writes any application code.

The Claude API's beta token counting endpoint works with plain curl. She sends a POST to `/v1/messages/count_tokens` with a JSON body containing `messages` and `model`. The fields `system`, `thinking` and `tools` are optional additions.

```bash
curl https://api.anthropic.com/v1/messages/count_tokens \
    -H 'Content-Type: application/json' \
    -H 'anthropic-version: 2026-10-21' \
    -H "Authorization: Bearer $ANTHROPIC_API_KEY" \
    -d '{"messages": [{"content": "Hello, world", "role": "user"}], "model": "claude-opus-5-5", "thinking": {"type": "adaptive"}}'
```

Her key is read from the `ANTHROPIC_API_KEY` environment variable and sent as a bearer token. This request counts for the model `claude-opus-5-5` with `thinking` set to `{"type": "adaptive"}`. No message is created, and the count comes back in `input_tokens`.